**How to Reproduce the Exploration Phase of the "How We Claude Code" Workshop**

Phases 1 and 2 of the "How We Claude Code" workshop ship as prompts only, so anyone who wants the phase 1 spec has to run the prompt and produce it. The workshop lives in Anthropic's anthropics/cwc-workshops repository on GitHub and is a sample that is not maintained.

1. **Open the prompt file.** It is `how-we-claude-code/phase-1-exploration/PROMPT.MD`. Below the copyright and license comments sits a single sentence, written in the user's voice. It starts "I want to build a bill-splitting app" and asks Claude to help carry that idea through to a spec, the written description of the product.

2. **Give the sentence to Claude.** It requests two steps in sequence, a brainstorm and then an interview.

3. **Brainstorm the audience.** The opening step asks Claude to think through, together with you, who the bill-splitting app is meant to serve.

4. **Answer the interview.** In the second step Claude is asked to "interview me in-depth" about what to build. The prompt specifies the instrument for this questioning by name: the AskUserQuestion tool.

5. **Address the unclear points.** The prompt directs Claude to focus the interview on "pulling out any ambiguities to create a spec", so this is where the unsettled parts of your idea are meant to come up.

The workshop's README describes the result of phase 1 as a product spec for a no-account, link-based bill-splitting app. Phase 2, in `phase-2-planning/`, covers four divergent visual design directions for that spec, each rendered as static HTML mockups for side-by-side comparison.